The project board at a kayak rental company shows two cards about encryption keys, and the developer of its trip-planning chat wants to know whether they are duplicates and whether either blocks the launch.

They are separate matters in Enterprise Frontier Safeguards (EFS, in beta). The first card is the KMS key of the Amazon S3 bucket used for customer-owned storage. You create it along with the bucket, and Anthropic checks it when you test or activate the setup. The second card is a customer-managed key for the workspace.

A workspace can use customer-owned storage without a customer-managed key, so the second card doesn't block attaching the bucket. Anthropic strongly recommends one, though, and having the bucket's KMS key doesn't settle the question. Review what a customer-managed key adds beyond the bucket's own key before deciding.